A quoting app for landscaping crews drops a job whenever the Claude API returns HTTP 503, out of worry that resending might charge a crew twice. Now and then the company's own internal calls fail this way too.

Resending is the right move. The app uses linked billing, the Claude Platform OAuth beta where a customer's Claude organization pays for your requests. A 503 `overloaded_error` there means that the Claude API couldn't confirm whether it can bill the customer, so the request was neither served nor billed. A request that bills no customer gets the same error when the Claude API can't read your organization's billing settings.

Replace the drop with retries that use backoff. When the response includes a `retry-after` header, wait at least that long before the next attempt. Behavior can change during the beta.